A new hire on a telecom company's tooling team pastes a group ID from an old chat message into a script that stores Claude Code rules. The response is HTTP 404, although she included the beta header.

The body explains why. If `error.details.error_code` is `rbac_group_not_found`, the RBAC Group named in `POST /v1/organizations/claude_code/managed_settings/rbac_groups/{rbac_group_id}` is not one of the organization's groups. She should fetch the correct ID, which starts with `rbac_group_`, from the RBAC Groups API and use it in the path.

Checking the code matters because a `404` has other causes here. The Claude Code Managed Settings API is in beta for Claude Enterprise organizations only, and it also returns `404` when `anthropic-beta: ce-claude-code-managed-settings-2026-10-06` is missing or the organization is not enabled for the beta.